Two signals, one in the headers and one in the body, let Anthropic tally use of self-hosted Claude Managed Agents on traffic that gets to it, for example through the Claude API or Microsoft Foundry. The body signal survives a proxy that deletes the header, and it is the `cma-server` label in `metadata.user_id`. The header signal names the server software with its version on all model calls and model-listing requests, and it is `User-Agent`.